**`get_alerts`: empty results and missing fields (Rust MCP weather server)**

`get_alerts` is the tool in the Rust Model Context Protocol (MCP) weather server tutorial (revision 2026-07-28, `rmcp` crate) that returns weather alerts for a US state. An empty result counts as success: the tool sends the text "No active alerts for this state." along with an empty array as structured content. Fields that the weather service leaves out receive defaults through `unwrap_or_else`. `format_alert` and `dual_channel_result` are the server's helpers for rendering an alert and for combining text with structured content:

```rust
let text = if alerts.is_empty() {
    "No active alerts for this state.".to_string()
} else {
    alerts
        .iter()
        .map(format_alert)
        .collect::<Vec<_>>()
        .join("\n---\n")
};

dual_channel_result(text, &alerts)
```